One feature of an internal Zoom App works on a support engineer's laptop but fails for a colleague in sales. The engineer suspects that the two machines run different versions of the Zoom client and wants the app to report what is missing.

In the Zoom Apps SDK, an app lists the capabilities it wants when it calls `zoomSdk.config()`. The response has an `unsupportedApis` property, which holds capabilities that were requested but are not available in the current client version. The zoom-apps-sdk skill in the partner-built Zoom plugin for Claude (anthropics/knowledge-work-plugins) advises checking it after `config()`:

```javascript
const configResponse = await zoomSdk.config({
  capabilities: ['getMeetingContext', 'getUserContext', 'runRenderingContext'],
  version: '0.16'
});

console.log(configResponse.unsupportedApis);
```

The skill presents this as an additional check. It also says to call `zoomSdk.getSupportedJsApis()`, because not all APIs are available in every running context, the Zoom surface where the app is loaded.